**Building a color token name for an MCP App**

To color a surface, a label, or an edge in an MCP App (an interactive interface shown in Claude), pick one of ten suffixes: `info`, `danger`, `success`, `warning`, `disabled`, `ghost`, `inverse`, `primary`, `secondary`, or `tertiary`. All ten exist for backgrounds, for text, and for borders alike. Attach the suffix to `color-background-`, `color-text-`, or `color-border-` to get the name of a CSS custom property supplied by the host client, such as `color-text-danger` or `color-border-warning`.

```css
.card {
  color: var(--color-text-danger);
  border-color: var(--color-border-danger);
}
```